Claude Fable 5.2 and Claude Mythos 5.2 are two Claude Platform models that Anthropic launched on November 9, 2026. They are built for demanding reasoning and long-horizon agentic work. The model ID for Claude Fable 5.2 is `claude-fable-5-2`, and the ID for Claude Mythos 5.2 is `claude-mythos-5-2`. The two models share one price: $8 USD per million tokens (MTok) of input and $40 USD per MTok of output.